`context.callAgent` performs the classification step in the Finance Email Tracker, the example TypeScript listener in the UI State and Components Specification of the email-agent demo (anthropics/claude-agent-sdk-demos). It receives `prompt`, `schema` and `model: "haiku"`. The prompt holds the subject, the sender and only the first 1000 characters of the body text. The awaited result is cast to the `FinancialClassification` interface.

```typescript
const classification = await context.callAgent({
  prompt: `Analyze this email and extract financial information:
Subject: ${email.subject}
From: ${email.from}
Body: ${email.bodyText?.substring(0, 1000)}

Is this a financial email (receipt, invoice, payment confirmation)?
If yes, extract: amount, category, type (expense/income), date.`,
  schema, // JSON schema object describing the output
  model: "haiku"
}) as FinancialClassification;
```